**Where the use-case-triage verdict comes from**

The ai-governance-legal plugin, in Anthropic's GitHub repository anthropics/claude-for-legal, includes a skill called `use-case-triage`. Step 4 of that skill sorts a proposed AI use case into one of three buckets: APPROVED, CONDITIONAL or NOT APPROVED. The skill does not define these buckets itself. The buckets, the red-line definitions (uses the team treats as an automatic no) and the list of controls required for a CONDITIONAL result are all read from the team's practice profile, the file at `~/.claude/plugins/config/claude-for-legal/ai-governance-legal/CLAUDE.md`, under the headings `## AI use case triage criteria` and `## Use case registry`.

A playbook can be silent on the very point a use case turns on. In that case the skill instructs Claude to ask the user for a default position and to say that it will add the answer to the same CLAUDE.md file "so the next triage is consistent."

The verdict is then written in a fixed layout. A work-product header comes first; it follows the plugin config's `## Outputs` section and differs by the user's role. Below it are the use case as Claude understands it, the classification, and the registry match, given as Direct match, Near match with the entry's name, or No match. A reasoning passage of one to three sentences follows, and the red lines triggered are given as None or as a list.

What the reasoning must say depends on the verdict. An approval explains what makes the use case safe. A conditional result names what creates the risk that the conditions are managing. A rejection identifies the red line or policy position that applies.